# What can merge after MCP soft freeze

The soft freeze in the Model Context Protocol (MCP) release cycle, 2.5 months before release, limits what can be merged into the specification until the hard freeze arrives 1 month before release. In that window, only bug fixes, polish and clarifications are allowed, and they must fall within the frozen scope of the release. New features and substantial redesigns move to a later cycle.